**Q: Deploying a backend service that calls Claude next week. What do I need to check about the host before choosing a credential?**

Check whether the host has an identity provider, meaning a service that hands your workload a signed token stating what it is. GitHub Actions, AWS, Google Cloud, and Kubernetes all do this, and many platforms call them OIDC tokens.

- **It has one:** use Workload Identity Federation. This covers CI jobs, servers, and clusters, and gives your code short-lived tokens for the Claude API. An organization admin sets it up in the Claude Console.
- **It doesn't:** use a Developer API key, a secret that you create and send with each request.